**Attaching a workspace-limited AWS KMS key: the second step**

Attaching the key is the later of two steps when an AWS KMS key for Anthropic's customer-managed encryption keys (CMEK) is limited to specific workspaces. The earlier step is editing the key policy so that it includes the workspace's compartment ID, the identifier the policy uses for that workspace. A workspace that the policy doesn't list can't use the key.